Before dismissing a receptionist, the practice manager of a dental clinic wants to know which warning signs a lawyer should hear about. She is not a lawyer and has not yet consulted one.

For users in her position, the termination-review skill in Anthropic's employment-legal plugin has Claude prepare a brief for an attorney. That brief includes every high-risk flag the review surfaced, with detail. The flags it names are:

- recent complaint
- protected leave
- protected class plus timing
- whistleblower
- thin documentation
- comparator
- contract or handbook promise

The skill calls the high-risk flag scan the most important step of its workflow. If any flag fires, it tells Claude to escalate according to the table in the plugin's configuration and not to proceed without sign-off. Whichever flags apply to the receptionist's case appear in the manager's brief.